**Q: All I do is pull order numbers out of incoming emails, millions of them, and users are waiting on the result. What's the cheapest current Claude model that fits?**

Look at Claude Haiku 5.5 (`claude-haiku-5-5`). Extraction is one of the jobs it targets, along with classification and routing, and it is aimed at high-volume, latency-sensitive traffic. It has the lowest price in Anthropic's current lineup, from $0.10 per million input tokens and from $0.50 per million output tokens, and the latency rating Fastest. That rating only compares Haiku 5.5 with the other current models. The response time you actually see depends on prompt length, output length and thinking effort.